A small business in Food & Beverage, in Health, Wellness and Beauty, or in Retail belongs to one of the three sectors that VistaPrint mentions by name on its Claude marketplace plugin page. Businesses outside those categories are covered as well, because VistaPrint says it can help with custom printed products whether a business is in one of those fields "or something else."